On Priya's monitoring dashboard, some customers show up as thousands of one-event groups, while others lose their trail each time they restart their app. Her rate limits behave just as unevenly. She is a site reliability engineer, and her team labels traces, logs and rate-limit buckets with the per-connection identifier.

That identifier is the Model Context Protocol (MCP) session ID, and SEP-2567 (created 2026-03-11, Final status) describes her symptoms. Correlation by session ID was already inconsistent: against clients that open a session per tool call, every event lands in its own bucket, and against clients that don't resume sessions, the correlation breaks at every restart.

Because the SEP removes sessions, these uses need another scoping mechanism. The typical choices are the authenticated principal (the bearer token subject or API key) or a request-level correlation ID. Priya keys rate limits on the API key and traces on a request-level ID.